**Connecting Claude to an MCP server that uses an API key or bearer token**

Some remote MCP servers don't use OAuth and expect a fixed credential, for example a bearer token or an API key. Claude can still connect to them through a custom connector: the credential is entered while the connector is being added, and Claude then includes it with each request it makes. The place to enter it is the Request headers setting.